Sessions on Google Cloud's Agent Platform that run fast on Opus 5.6 and are billed at the fast mode price reflect a change in version 0.3.354 of the Claude Agent SDK for TypeScript. Opus 5.6 was the new default in that release. The change applied to sessions whose `settings` include `fastMode`, which makes that setting the one to check when fast mode charges appear.